Scrolling through every container's output is slow, and the on-call engineer for a gym chain's class-schedule server wants one quick command that shows whether the link to claude.ai came up properly after launch.

For a Claude Enterprise MCP tunnel installed with Docker Compose, filter the tunnel client's log for two phrases:

```bash
docker compose logs tunnel-client | grep -E "relay authenticated|at capacity"
```

A healthy install passes on both counts. There are `relay authenticated` lines, meaning that Anthropic accepted the install's connect token, and they list the route names configured for your MCP servers. There is also no `at capacity` line anywhere in the output. Any other result calls for the tunnel's connection troubleshooting.

A clean result here is a connection check only. The domain and certificate are proven correct by a tool call through the tunnel.